A support engineer is triaging two reports against Anthropic's TypeScript SDK. In one, the API returned a null where the types promise a value. In the other, retries misbehave. She needs to know where each fix should be made.

The CLAUDE.md of anthropics/anthropic-sdk-typescript says generator-owned behavior is fixed in the generator or the spec, and it sorts the cases. A real response that the generated types can't represent is a spec bug; its examples are a missing field, an unknown enum member and a nullability mismatch. Broken generated plumbing is a generator bug; its examples are request building, retries, SSE decoding and serialization.

Her first report is therefore a spec bug, and the second is a generator bug if the faulty retry code is generated. If a local patch has to land first, the PR should say that the real fix is upstream.